**Q: If bad timestamps stop the correlation, do I walk away from the investigation with nothing?**

No. When misalignment blocks correlation, the `root-cause-capa` skill in the Claude for Manufacturing plugin tells Claude to report what is known, which its time-alignment reference says is often still a great deal.

Lot clustering is the reference's illustration. The sample reply declines to correlate a spindle-load trace with inspection results, then reports that "all 14 failures trace to LOT-77219 and none to LOT-77188. That analysis does not depend on the clocks."

The reference considers such an answer more useful than a correlation, because it says which conclusions survive and which do not.